**How to retrace three checks from the run1-toml difference report**

Anthropic's code-migration-kit-with-claude-code keeps the artifacts of run1-toml, a port of toml 0.10.2's `encoder.py` from Python to TypeScript. Its difference report compares Translation A (rulebook-driven) with Translation B (scratch baseline). The steps below lay out three of its checks with the recorded results.

1. **Count the SILENCE markers in A.** These mark questions that the rulebook left unanswered. The report confirmed 9, at lines 49, 59, 73, 82, 95, 182, 355, 472 and 505, and noted that grep hits at 218 and 293 are cross-references. Because ValueError appears twice, the markers encode 8 distinct questions. All 8 were verified as genuine silences in the rulebook or inventory.

2. **Execute the Python original to test a claimed bug.** B claimed that `_dump_str` mishandles control characters, and the report found the claim true and understated. The input `'a\x01b'` comes out as `"ax01b"`, malformed TOML with the escape backslash dropped. Strings that start with a control character crash the function with IndexError, as verified for these four inputs:

```
'\x01'   '\x1b[31m'   '\x00'   '\x7f'
```

3. **List the public names in each port.** A preserved all names and classes, among them `TomlPreserveInlineDictEncoder` and the `_dict: DictFactory` parameter, and it kept `TomlNumpyEncoder` and `TomlPathlibEncoder` as documented shims. B had no `_dict` parameter and neither the numpy nor the pathlib encoder. It also renamed `TomlPreserveInlineDictEncoder` to `TomlPreserveInlineTableEncoder`, and its constructors took options objects.